**Connected tools in Claude voice mode**

Claude voice mode, the beta feature for speaking with Claude and hearing its replies, can use the tools a user has connected, like Gmail, Google Calendar, Google Docs, and Slack. Typical spoken requests include catching up on email, checking the calendar before a meeting, and summarizing a thread, all without leaving the conversation. Two limits apply. Not every result can be shown on screen while in voice mode, and a request that uses several tools at once can add a short delay.